**Sign in with Claude Console, Import from claude.ai, and the built-in browser**

Sign in with Claude Console, Import from claude.ai, and the built-in browser are optional features of Claude Desktop on third-party (3P) that add connections to Anthropic when turned on. Sign in with Claude Console is used for the Claude API when there is no static key or credential helper. Import from claude.ai connects only while a user signs in to claude.ai and fetches an export in the import wizard. The built-in browser connects for its site safety check.